The replacement is nearly ready at a sports statistics provider: the breached link to Claude is gone, the new ID and domain are entered, and the same GitOps app will deploy it. The engineer is about to press sync and wonders whether any setting needs a temporary change.

One does. When a replacement MCP tunnel in Claude Enterprise is first installed through a reused Argo CD Application, the engineer records the current `setup.skip` value and then sets this in the Application:

```yaml
setup.skip: false
```

Automated sync was turned off when the compromised tunnel stack was stopped, and it stays off for now. After the first successful sync, the engineer puts `setup.skip` back to the recorded value and restores automated sync. If that sync hasn't succeeded yet, neither is restored.